**A session launched by our cron schedule shows `budget_reached`. Does that mean all of the deployment's runs together used up the money?**

It doesn't. `budget_reached` concerns that one session. When a scheduled deployment in Claude Managed Agents (beta) has a `budget`, each session it starts gets its own copy of the cap and then behaves like any other budgeted session: it pauses with `budget_reached` once its own list cost reaches the cap. Spending by earlier runs doesn't count toward it.

For example, with an amount of `"500"` (cents, so $5), this session paused because it alone reached about $5. The next scheduled run starts a new session with a fresh copy of the deployment's cap.